A meal-planning app asks the Claude API to condense a long chat whose last message is "What should I cook on Friday?" The screen shows an empty chat bubble, because the code expected an answer to that question.

This is how on-demand compaction behaves. The beta feature, enabled with the `compact-2026-09-04` header and `"compaction": {"type": "summarize"}`, summarizes all messages in the request a single time. What comes back is the `compaction` block, which holds the summary and its signature, and nothing else: no reply and no thinking. The stop reason identifies the case, as this Python SDK check shows:

```python
if response.stop_reason == "compaction":
    print("Summary received; there is no reply to display.")
```

The app should treat that response as a summary to store in its history in place of the messages it sent.